**Q: Spring AI Java MCP weather server: build command, and where does the output land?**

Run the Maven wrapper:

```bash
./mvnw clean install
```

The build produces `mcp-weather-stdio-server-0.0.1-SNAPSHOT.jar` and places it in the `target` folder. That JAR is the packaged Model Context Protocol (MCP) server. A host such as Claude for Desktop, or a Java MCP client of your own, launches it with `java -Dspring.ai.mcp.server.stdio=true -jar` followed by the absolute path to the file.

The project requires Java 17 or higher and Spring Boot 4.1.x or higher. It uses MCP protocol version 2025-11-25, so clients that also support that version can connect, while clients limited to 2026-07-28 cannot.